A newly used Azure subscription inherits no zero data retention (ZDR) for Claude in Microsoft Foundry from the rest of your accounts. ZDR that you already have on another subscription stays with that subscription, and ZDR on your Claude Console organization stays with that organization. Until Anthropic turns the arrangement on for the subscription in question, treat it as off. The arrangement that Anthropic enables per subscription on Foundry is legacy zero data retention, or Legacy ZDR.